**I maintain a stdio MCP server for Claude Code. When someone resumes a session, will my server see the same session ID that their hooks see?**

It will on Claude Code 2.1.163 or later. That release, dated June 4, 2026, changed things so that stdio MCP servers receive the same `CLAUDE_CODE_SESSION_ID` as hooks and Bash when a session is continued with `--resume`. With one shared value, you can match what your server records against what hooks or Bash commands record for the resumed session. The change was reported for MCP servers that use stdio, and specifically for the `--resume` case.